Before connecting Claude to a real warehouse-picking system, a developer wants a minimal Python check that a request reaches a test server on the private network.

An MCP tunnel on Claude Platform (research preview) exposes private Model Context Protocol (MCP) servers, and the Messages API calls them through the beta MCP connector. With the Python SDK and `claude-opus-5-6`:

```python
client = anthropic.Anthropic()

response = client.beta.messages.create(
    model="claude-opus-5-6",
    max_tokens=1000,
    messages=[{"role": "user", "content": "Use the hello tool to greet tunnel."}],
    mcp_servers=[
        {
            "type": "url",
            "url": "https://echo.YOUR_TUNNEL_DOMAIN_HERE/mcp",
            "name": "echo",
        }
    ],
    tools=[{"type": "mcp_toolset", "mcp_server_name": "echo"}],
    betas=["mcp-client-2025-11-20"],
)

print(response)
```

Replace `YOUR_TUNNEL_DOMAIN_HERE` with your tunnel domain. The `mcp_servers` entry gives the server's address and name, and the `mcp_toolset` entry in `tools` refers to it: `mcp_server_name` matches `name`, both `"echo"` here. Send the request in the workspace where the tunnel was created, once the tunnel is active.